For a board retrospective, an operations manager called Hannah wants Claude to compare four quarterly presentations at once. Each runs to 30 slides, and her plan is to attach all four to a single Claude API call because no individual file looks large.

The count that matters is the combined one. According to the Claude Cookbook recipe "Working with charts, graphs, and slide decks", published March 3, 2024, a single request can include only 100 pages in total across all provided PDF documents. Hannah's four decks add up to 120 pages, which exceeds that figure, while three of them (90 pages) would fit. The recipe says the limit is intended to increase over time.

As a way around it, the recipe has Claude use its vision capabilities to narrate a deck into text. Hannah could narrate each deck separately and run her comparison on the resulting text.